# Restart or reconfigure? A proxy decision guide for Claude Desktop on 3P

Some proxy problems in Claude Desktop on 3P come from a stale value and clear with a restart. Others come from the network setup and need an administrator. In this guide, "the agent" is the Claude Code engine that runs sessions, and "the inference endpoint" is your gateway URL or provider endpoint.

**Did the trouble begin after the device moved to another network?** Quit and reopen Claude Desktop in these cases:

* New sessions are still sent to the proxy of the network you left. Reopening the app makes it forget that proxy.
* Tools from the built-in GitHub connector fail. The connector's server is still using the proxy that the app resolved when that server started.

**Do sandboxed commands on a Mac run without a proxy while the app has one?** Look at where the PAC (proxy auto-configuration) script is hosted. The sandboxed shell, the isolated environment for a task's commands, needs its own copy, and macOS can block that download from a plain `http://` address. Move the script to `https://`.

**Does inference succeed in Code sessions while web fetches or MCP connections fail?** Examine the proxy answer for the inference endpoint, because the agent uses that one result for its traffic. Either the resolved proxy does not carry the failing traffic, or the answer was `DIRECT` and the agent was given no proxy. If the agent is connecting directly while the app is proxied, adjust the PAC rule for the inference host or pin `egressProxyUrl` in managed configuration.